Five platforms differ in which Claude models they cover yet match on two points: each shows beta status, and each lists a single API, the Messages API. The platforms are Claude Platform on AWS, Amazon Bedrock (bedrock-runtime), the Google managed and Anthropic managed versions of Claude Models on Google Cloud, and the Claude API. The feature behind this pattern keeps customers' safety data in a bucket that the serving company or the customer holds. Its name is Enterprise Frontier Safeguards (EFS), offered here for a company's customer traffic.